**Q: I thought everything about Skills on the Claude API was beta, so I've been adding beta headers to every call. Do creating, listing and deleting skills still need them?**

They do not. The Skills API is generally available (GA) in SDK 2.x of the Anthropic Python SDK, so the `client.skills` management calls (create, list, delete) need no beta header. The message request that uses a skill is a different case. In the Claude Cookbook custom Skills tutorial published October 15, 2025, the `test_skill` helper, which sends a test prompt with a custom skill attached, passes three betas to `client.beta.messages.create`.

```python
# Management call: no beta header
client.skills.list(source="custom")

# Message request: three betas
client.beta.messages.create(
    betas=[
        "code-execution-2025-08-25",
        "files-api-2025-04-14",
        "skills-2025-10-02",
    ],
    # ... model, max_tokens, container, tools, messages
)
```